`List` exists on the beta `Credentials`, `Domains` and `Targets` resources of Claude Tag bundles in the Anthropic Go SDK. Each version takes a `bundleID` string and sends GET to `/v1/organizations/claude_tag/bundles/{bundle_id}/` followed by `credentials`, `domains` or `targets`. The return value is a `*pagination.PageCursor[...]` whose element type depends on the resource.

```go
client.Beta.Organization.ClaudeTag.Bundles.Credentials.List(ctx context.Context, bundleID string, params anthropic.BetaOrganizationClaudeTagBundleCredentialListParams) (*pagination.PageCursor[anthropic.BetaClaudeTagBundleCredential], error)
client.Beta.Organization.ClaudeTag.Bundles.Domains.List(ctx context.Context, bundleID string, params anthropic.BetaOrganizationClaudeTagBundleDomainListParams) (*pagination.PageCursor[anthropic.BetaClaudeTagBundleDomain], error)
client.Beta.Organization.ClaudeTag.Bundles.Targets.List(ctx context.Context, bundleID string, params anthropic.BetaOrganizationClaudeTagBundleTargetListParams) (*pagination.PageCursor[anthropic.BetaClaudeTagBundleTargetUnion], error)
```